The first-run wizard of a subtitle-translation tool asks where the user's Claude access comes from. Right now it shows one flat list of long names, and testers get lost in it. The developer wants headings by company and needs to know how many choices sit under each.

The tool sends its prompts through the Messages API, which seven platforms support. They fall into four groups:

| Heading | Count | Platforms |
| --- | --- | --- |
| Anthropic | 1 | Claude API |
| AWS | 3 | Amazon Bedrock, Amazon Bedrock (bedrock-runtime), Claude Platform on AWS |
| Google Cloud | 2 | Claude Models on Google Cloud (Anthropic managed), Claude Models on Google Cloud (Google managed) |
| Microsoft | 1 | Microsoft Foundry |

A user who picks AWS sees three follow-up options and a Google Cloud user sees two. The Messages API is Available for all models on all seven.